**How are `scope` and `source` shaped in a spend summary?**

*Q: Working with the Claude API's Get Spend Limit Increase Request endpoint. Inside `spend_summary` there are `scope` and `source` keys. Do they look like the `actor` object with a name and email?*

They are smaller than that. In Anthropic's example response for this Claude API endpoint, `scope` and `source` are each objects with only two fields, a `type` of `"user"` and a `user_id`:

```json
{
  "scope": {
    "type": "user",
    "user_id": "user_01WxYzAbCdEfGhJkMnPqRsTu"
  },
  "source": {
    "type": "user",
    "user_id": "user_01WxYzAbCdEfGhJkMnPqRsTu"
  }
}
```

The `actor` object in the same example uses the type `"user_actor"` and adds `deleted`, `email_address` and `name`. The example's `scope` and `source` objects use the shorter type `"user"` and carry none of those three extra fields.